**Q: Security flagged that an API key is reachable by scripts in our Claude Managed Agents deployment, and we can't remove it this quarter. Are human approvals for custom tools worthless until then?**

There is a fallback. The risk is real: the TypeScript reference custom tool loop accepts the first processed `user.tool_confirmation` for a call from any sender, so a script that can use an API key, a Claude API access token or a self-hosted worker's cloud credentials can approve its own call.

When you cannot keep those credentials out of reach, rely on your own record:

1. Record your user's answer before you send the confirmation.
2. Run a call whose `evaluated_permission` is `ask` (approval needed) only if that record allows it.

An allow sent by a script then has no matching record, so your client does not run the tool.